`OrganizationInvite` is the object that the Claude API's Get Invite endpoint returns. It represents the one organization invite whose ID was given as `invite_id` in `GET /v1/organizations/invites/{invite_id}`. In the example 200 response, the object is JSON with `"type": "invite"` and includes fields such as `id`, `email`, `role` and `status`.